**Running Claude Tag sessions on self-hosted runners that everyone shares**

An engineering team wants a Slack channel's Claude Tag sessions to run on a self-hosted runner pool that any member may use. The beta Claude Tag API, available to Claude Enterprise organizations, allows this for a channel or a workspace. It refuses only when the level is starting from a restricted pool (one limited to some members): that change gets `400` and `runner_pool_restricted`. In the allowed case, the pool's `ccpool_` ID goes in the `environment_id` setting.